A brewery's recipe assistant on the Claude API runs out of room much sooner than its developer predicted. The prediction added up only the brewers' typed questions. It ignored a long system prompt on house styles, eight tool definitions, fermentation readings returned by those tools, and uploaded photos of lab sheets.

All of these share the context window, the text Claude can reference while generating a response, including the response itself. The input side consists of the system prompt, the tool definitions and every message in `messages`, with tool results, images and documents included. What Claude generates for the turn also counts, and so does its extended thinking.

The developer should budget for the whole request plus the reply. Each response's `usage` field reports what the request consumed, and the token counting API gives an estimate before sending.